**Seeing `<REDACTED>` instead of a prompt in Claude Code traces**

By default, a Claude Code trace (beta) shows how many characters a prompt had and how long its turn lasted in wall-clock time, but hides what the user typed. On the `claude_code.interaction` span, the first two values arrive ungated as `user_prompt_length` and `interaction.duration_ms`. The text belongs in `user_prompt`, which reads `<REDACTED>` until the environment variable that unlocks it is set: `OTEL_LOG_USER_PROMPTS=1`.